Ines builds an internal coding agent in Python and has attached a callback to one of its lifecycle events. She wants that callback's execution put off, with a five-second limit, and she isn't sure what to return.

The Python Agent SDK (`claude-agent-sdk`) calls these callbacks hooks, and one of the two return types for a hook, `AsyncHookJSONOutput`, defers hook execution. It is a `TypedDict` with two fields:

```python
class AsyncHookJSONOutput(TypedDict):
    async_: Literal[True]
    asyncTimeout: NotRequired[int]
```

Setting `async_` to `True` defers execution. The optional `asyncTimeout` is a timeout in milliseconds, so five seconds is `5000`:

```python
return {"async_": True, "asyncTimeout": 5000}
```

In Python code the key is spelled `async_`, with the trailing underscore. The SDK converts it to `async` automatically when it sends the value to the CLI, so Ines does no renaming herself.